**So engineers hand AI the routine, checkable work and keep the judgment calls. Is that how Anthropic's 2026 Agentic Coding Trends Report describes it?**

That matches. According to the report, engineers describe using AI for tasks that are easily verifiable, well-defined or repetitive. What they keep for themselves is high-level design decisions and anything that requires organizational context or "taste," a word the report puts in quotation marks. This split comes from how engineers describe their own practice, and Anthropic presents it under the heading "The collaborative reality," where it argues that engineers are becoming more "full-stack" rather than being replaced.